Where does the extra header go? The question comes from the developer of a crossword-clue writer, who wants a backup model for the moments when Claude Fable 5.2 declines a request. His plan was to splice a header into the outgoing HTTP request by hand.

The Anthropic PHP SDK has a named argument for this: `betas`. Server-side refusal fallback is a beta feature of the Claude API, so the call goes through `$client->beta->messages->create()`. The `fallbacks` argument lists the fallback model, `claude-opus-4-8`, and `betas` carries the header value `server-side-fallback-2026-07-01`.

```php
use Anthropic\Client;

$client = new Client();

$message = $client->beta->messages->create(
    model: 'claude-fable-5-2',
    maxTokens: 16000,
    messages: [
        ['role' => 'user', 'content' => 'Write a cryptic clue for LANTERN.'],
    ],
    fallbacks: [['model' => 'claude-opus-4-8']],
    betas: ['server-side-fallback-2026-07-01'],
);
```

Fallbacks are opt-in, and a refused request sent without them simply stops.